**I always figured API versions were opt-in, and that a plain Claude API call just runs "unversioned." True?**

No. Every request to the Claude API uses an API version, including requests where your own code never names one. There is no unversioned mode. With the Anthropic Python SDK, an ordinary `client.messages.create(...)` call goes out under the API version that was current when your SDK's major version was released. As a concrete case, version 2.0.0 of the `anthropic` package is the first release to use API version `2026-10-21`. If you want your Python requests on a newer API version, you upgrade the SDK to a new major version.